**Q: We set `server.goMemLimit` in our Helm values a while ago. Does that matter now that we want bigger threads on self-hosted Claude Managed Agents?**

Yes, it has to go up along with the container's memory. On Kubernetes, the default event read limit (the most bytes of one thread's events that the server reads into memory) depends on the memory limit in `server.resources.limits.memory`. The server Helm chart sets that to 6 GiB by default, which gives a read limit of 1 GiB, and 10 GiB gives 2 GiB. Raise that value, raise `server.goMemLimit` as well, and apply the change with `helm upgrade` followed by a rollout restart. Run the upgrade from the installed release's archive, not a newer one, with every values file and `--set` value that your servers use now.